In the Verification Portal, linking for user profiles has two limits. A link joins an AWS account (Amazon Bedrock) or a Google Cloud project (Claude Models on Google Cloud, Google managed) to the Anthropic organization that creates your user profiles, whose IDs attribute Claude requests to end customers. The first limit is exclusivity: the portal refuses an account or project that is already linked to another organization. The second is quantity: it limits how many you can link. Your Anthropic account team handles requests to move a link or to link more.